**Q: I'm new to agent tooling. Does everyone at Freedom Forever who sets up a Claude workflow have to write code against the SDK?**

They don't. Freedom Forever, the residential solar installer, built an internal "agent console" on top of Claude Agent SDK, the framework that runs its production agents. According to Anthropic's case study, the console manages workflows and serves as a platform for the entire team. Only a handful of developers work directly in the SDK layer, while many more people use the console's UI to configure skills and workflows. The console is Freedom Forever's own internal tool, built by the company itself.